Vault validation, webhooks, outcomes and multiagents for Managed Agents all gained API support in Anthropic's command-line tool in a single release on 2026-05-06. Anyone tracing when these four capabilities entered the anthropics/anthropic-cli project will find them listed under version 1.7.0 of the `ant` CLI, the third release of May 2026.